**Review comments on a draft file check runbook**

These comments correct a draft runbook for file checks, the Inference hooks beta in which a Claude Enterprise organization's AI security server allows or denies files uploaded on claude.ai.

> "Every request will contain the file itself."

The request, a file frame, carries content only with **Send file content** on. Otherwise the server works from metadata, sensitivity labels, the app used, the conversation ID if the app supplies one, and whichever of the member's ID, email address and group names are available. Microsoft Purview sensitivity labels (MIP labels) can be checked that way without the full file.

> "Provision a second endpoint and secret for files."

Remove this step. File checks share the prompt check endpoint and signing secret, and also **Failure handling**, which applies when the server doesn't answer. Shadow mode, the rollout percentage and **Limit by role** carry over.

> "Members always see our deny text."

Change "always" to "usually." The typical message is the server's `deny_reason` and then the custom blocked prompt message, but certain screens and older app versions can display a general error or nothing. Add that members might need to remove the refused file before their typed message will send.

> "Zero data retention turns off file checks."

It doesn't. File checks behave the same under zero data retention and under customer-managed keys.

> "Once enabled, no file gets past the server."

This overstates the feature, which is not a hard boundary. It leaves out some Claude products and some paths that content takes to Claude, and a member determined to bypass it can.